Asked to test the `api` package, `claude-opus-5-6` emits this block on the Messages API:

```json
{ "type": "tool_use", "id": "toolu_01", "name": "run_tests", "input": { "package": "api" } }
```

The suite takes minutes, so the application launches the job and responds without delay, in a `user` message containing:

```json
{ "type": "tool_result", "tool_use_id": "toolu_01", "content": "Started job 12. The tests are still running.", "status": "running" }
```

The text says what was started, and the status keeps the call unfinished. Async tools, a feature of Claude Opus 4.8 and newer models, term this kind of reply a running result.